`best_description` is the field in the JSON returned by the description optimization loop of skill-creator, a skill in the anthropics/claude-plugins-official repository that helps create and improve other skills. The loop selects it by test score rather than train score to avoid overfitting. In the last step of optimization, "Step 4: Apply the result", skill-creator tells Claude to take `best_description` and update the skill's SKILL.md frontmatter with it. Claude then shows the user the description before and after the change and reports the scores.